**Glossary: terms in a Claude API tool call**

The entries below follow the order in which a developer meets them when building a tool-using agent on the Claude Messages API.

**Tool.** A function that the developer's program can run and that is announced to Claude in the request's `tools` array. The running example is `create_calendar_event`.

**`description`.** The text in a tool definition that says what the tool does, such as "Create a calendar event with attendees and optional recurrence." Claude weighs this text together with the user's request when it determines whether to call the tool.

**Tool use lifecycle.** The four-step exchange around a call. First, a request carries the user message and the `tools` array. Second, Claude answers with a `tool_use` content block. Third, the developer's code runs the tool. Fourth, another request returns the output in a `tool_result` block.

**`tool_use` block.** Claude's side of the call. It holds the tool's `name`, the structured `input` and a unique `id`.

**`tool_use_id`.** The field on a `tool_result` block that says which call the result answers. Its value must equal the `id` of that call's `tool_use` block.

**`stop_reason`.** The response field that directs the program's next move. With `"tool_use"`, Claude is waiting for a tool result. With `"end_turn"`, which follows the result in a one-call exchange, the content is natural language meant for the user.

**Agentic loop.** Code that keeps running tools and feeding results back to Claude when a task needs several calls.

**Tool runner.** An SDK abstraction that can take the place of a hand-written agentic loop. Anthropic's five-ring tutorial "Build a tool-using agent" introduces it after the developer has written the loop by hand.